**Down then Enter answers No**

Anyone used to confirming with Down followed by Enter should know that Claude Code 2.1.331 (November 23, 2026) made that key sequence give No on certain questions. Yes moved to the top of the list while No remained the starting choice. The affected questions were the one for stopping auto-connect in `/ide` and the ones for `/rewind`, `/compact` or `/clear` inside a subagent's view.